**Q: Zoom refresh works once, then fails with "Invalid refresh token" (4735). My guess is we're resending an old refresh token. Plausible?**

Your guess matches the cause given by the OAuth token lifecycle guide in the partner-built Zoom plugin (Anthropic's knowledge-work-plugins repository). It attributes this symptom to using an old refresh token after it was rotated. Rotation means Zoom returns a new refresh token with every refresh, and the one you sent stops being valid. The guide suggests two checks. In the database, confirm that the new refresh token is actually being saved. In the code, confirm that the refresh logic updates both `access_token` and `refresh_token`. An app that stores only the access token will send the invalidated refresh token on its next attempt.